**Q: The Cookbook's research agent had both WebSearch and Read locally, but the hosted server only gets WebSearch. Is that an oversight? Read seems harmless.**

The change is deliberate. In the Claude Cookbook's hosting notebook for a Python Claude Agent SDK research agent (May 22, 2026), the hosted HTTP server narrows the tool list from WebSearch and Read to WebSearch only. The server has no upload path, so users can't give the agent files to open. The only files Read could reach are other sessions' transcripts and the container's own environment. A prompt-injected web result, meaning search content that carries instructions aimed at the agent, could lead it into leaking them. The system prompt is unaffected and is imported straight from `research_agent.agent`.